**Where do I go from Claude Sonnet 3.7?**

*We've got an old batch of scripts pinned to `claude-3-7-sonnet-20250219`. My plan was to step up gently to Claude Sonnet 4. Good idea?*

That step isn't open to you on the Claude API, because Claude Sonnet 4 was itself retired on June 15, 2026. The recommended replacement for Claude Sonnet 3.7 is `claude-sonnet-5-5` (Claude Sonnet 5.5).

The scripts need the change in order to run at all. Anthropic deprecated `claude-3-7-sonnet-20250219` on October 28, 2025 and retired it on the Claude API on February 19, 2026, and requests to a retired model fail. Change the pinned ID to `claude-sonnet-5-5` and test the scripts on your own tasks.